**Briefing: the Zoom Video SDK command channel on Windows**

Anthropic's knowledge-work-plugins repository on GitHub contains a Zoom plugin under `partner-built/zoom-plugin`. Among its Zoom Video SDK for Windows examples is a page titled "Command Channel", which supplies complete working C++ code for custom command messaging between participants. For an official sample, the page points to `VSDK_CommandChannel` in the zoom/videosdk-windows-rawdata-sample GitHub repository.

The command channel is the Video SDK feature that lets participants exchange custom data with each other. The plugin's example names four use cases for it: application-specific signaling, game state synchronization, custom control messages and real-time collaboration data.

A message passes through two roles. The sender first obtains the channel with `getCmdChannel()` and then calls `sendCommand()` or `sendCommandToAll()`. On the other side, the receiver is notified through the `onCommandReceived(sender, command)` callback, which carries both the sending user and the command.

The example lists three limits. The maximum message rate is 60 messages per second. The recommended maximum message size is about 1KB. Reliability is best effort, so delivery is not guaranteed.

One more property affects application design: commands are not persisted. A participant who joins late will not receive the commands that were sent earlier.